When Anthropic has an updated version of a Claude model ready, it publishes that version under a new model ID, and the weights and configuration behind existing IDs are left as they were. The practical effect is that requests are not redirected to a newer or better-performing model. A service built on Claude Sonnet 4.6 goes on receiving the same snapshot until its code names a different ID, because the dateless ID `claude-sonnet-4-6` is fixed to that one release.